**Migration to `computer_toolset_20260801`: when it becomes necessary**

Migration to `computer_toolset_20260801` replaces either earlier beta version of Claude's computer use tool, `computer_20251124` or `computer_20250124`. It is not forced on an integration that stays on a model listed for its version, such as Claude Opus 4.8 with `computer_20251124` or Claude Haiku 4.5 with `computer_20250124`; that code keeps working unchanged. The upgrade has to happen before moving to a model that accepts the toolset but not the version in use, and Claude Opus 5.6 is one such model. Apply all of the migration changes together.